An event ticketing service offers emailed sign-in links. Its developer realizes that the account logged in to a browser could change between the moment the consent page for its Claude connector appears and the moment the user clicks allow.

Someone can trick a browser into logging in to the wrong account, and an emailed sign-in link is one way. Signing in with Claude (beta) addresses this on the permission screen, the page where a person allows an OAuth client to access their account. The email address displayed there lets the person notice.

The server adds a check as well. The form includes the displayed account's ID. On submission, the server continues only if that ID matches the account logged in to this browser's session. Otherwise it shows the login page, or shows the screen again for the logged-in account.